A conference planner's agent clicks "Sponsor kit". The site opens a second page and begins sending a ZIP, and then your automation throws an exception. Two things happened that Claude should learn about, yet the call failed.

The browser use tool (`browser_toolset_20260801`) keeps side effects off error results. A result with `is_error: true` has no `browser_state` block and must never carry `state_changes`:

```json
{
  "type": "tool_result",
  "tool_use_id": "toolu_01D7FLrfh4GYq7yT1ULFeyMV",
  "toolset_name": "browser",
  "is_error": true,
  "content": "Error: The click on ref_3 timed out."
}
```

The next successful result catches up, treating the two differently. The download event is postponed: put `download_started` in that result's `state_changes`. The tab never gets a `tab_opened` entry; simply list it in that result's `tabs` inventory along with the others.